**The general-comms.md guide in Anthropic's internal-comms skill**

Skills, as Anthropic describes them in its GitHub repository anthropics/skills, are folders of instructions, scripts, and resources that Claude loads dynamically to improve performance on specialized tasks. One of them, the internal-comms skill, contains the file `skills/internal-comms/examples/general-comms.md`. That file covers the leftover cases: internal company communication that "doesn't fit into the standard formats (3P updates, newsletters, or FAQs)."

The guide has two parts, and they apply at different moments.

The first part is a numbered list headed "Before proceeding," which Claude is told to work through ahead of any drafting:

1. Ask the user about their target audience.
2. Understand the communication's purpose.
3. Clarify the desired tone. The guide names four tones: formal, casual, urgent, and informational.
4. Confirm any specific formatting requirements.

The second part governs the text itself. Five general principles are listed, in this wording:

- "Be clear and concise"
- "Use active voice"
- "Put the most important information first"
- "Include relevant links and references"
- "Match the company's communication style"

The two lists differ in what they depend on. The four preliminary steps gather details that change with each request, such as who will read the message and how urgent it should sound. The five principles stay the same whichever audience, purpose, tone, or format those steps turn up.